At a 30-person fintech startup, Omar's reporting agent serves both the founders and the backend team. He has started writing two near-identical setup functions and suspects most of the duplication is unnecessary.

The Claude Cookbook's chief of staff agent, written with the Python Claude Agent SDK, shows how little has to differ. It uses output styles, markdown files in `.claude/output-styles/` that define how the agent writes, and between its two clients the only option that changes is `settings`:

```python
executive = ClaudeAgentOptions(
    model="claude-opus-5-5",
    cwd="chief_of_staff_agent",
    settings='{"outputStyle": "executive"}',
    setting_sources=["project"],
)
technical = ClaudeAgentOptions(
    model="claude-opus-5-5",
    cwd="chief_of_staff_agent",
    settings='{"outputStyle": "technical"}',
    setting_sources=["project"],
)
```

The first selects the executive style; the second selects a detailed, implementation-focused one. Omar can collapse his setup into one function that varies that string, keeping `setting_sources=["project"]` in both cases so the files load.